**Phased-out outbound entries to delete**

Phased-out IP addresses are outbound addresses that Anthropic has stopped using for connections to customer systems. There are five, each written as a `/32` single address:

```text
34.162.46.92/32
34.162.102.82/32
34.162.136.91/32
34.162.142.92/32
34.162.183.95/32
```

Anyone who allowlisted them for Anthropic traffic should take them out of firewall rules and IP allowlists.